Sofia, a front-end developer working in VS Code, has been hand-editing Claude Code's settings files to change the automation that fires at points in a session. She keeps losing track of which file holds which entry.

Those entries are hooks, and the Claude Code extension for VS Code has a dialog for them. Version 2.1.269 (September 11, 2026) added the Hooks dialog to the extension's command menu. Sofia opens the command menu and selects it to view her hooks. From there she can add, edit, or remove hooks in three places: user settings, project settings, and local settings.

Some hooks cannot be changed from the dialog. Managed hooks, plugin hooks, and session hooks stay read-only. If the hook that bothers Sofia came from a plugin she installed, the dialog lets her look at it but not edit or remove it.